A handler that matches on one HTTP status, such as Python's `anthropic.RateLimitError` for 429, misses errors that arrive during a Claude API stream. So does a handler for one code's class, such as `anthropic.EnforcedSpendLimitReachedError`. These in-stream errors, called error events, carry the stream's 200 or no status at all. To tell them apart, catch the SDK's error-event type (`APIStatusError` in the latest Python SDK) and inspect `error.type`, for example for `overloaded_error`.